A vice president at an investment bank is reviewing a junior's spreadsheet. All overhead sits in one row, calculated as a share of gross profit and held flat for five years while sales double. He wants a standard to point to.

The `dcf-model` skill in the model-builder plugin of Anthropic's financial-services GitHub repository lists four operating expense principles for discounted cash flow (DCF) models. All percentages are based on revenue, not gross profit. The percentages should decline as revenue scales, which the skill calls operating leverage. Sales & Marketing (S&M), Research & Development (R&D) and General & Administrative (G&A) stay separate line items. EBIT, or earnings before interest and taxes, is calculated from total operating expenses (OpEx):

```
EBIT = Gross Profit - Total OpEx
```

The junior's single flat row on gross profit breaks the first three principles.